**Newbie question: several teammates have updated the same custom Claude skill. How can I see which versions it has?**

Call List Versions, an operation of the Claude Platform Skills API. It is a `GET` on the versions collection that belongs to one skill:

```
GET /v1/skills/{id}/versions
```

Put the skill's ID in place of `{id}`; with `skill_abc123` the path becomes `/v1/skills/skill_abc123/versions`. Don't confuse it with List Skills (`GET /v1/skills`), which lists skills and takes no ID. When one entry interests you, append its version to the path and you have Get Version, `GET /v1/skills/{id}/versions/{version}`. A `POST` to the collection path creates a new version instead of listing them.